The system that signs tokens for a translation bureau's servers is neither AWS, Google Cloud, nor Kubernetes. An engineer wants those tokens to vouch for the bureau's client portal when customers log in with Claude accounts, and she isn't sure the system qualifies.

Signing in with Claude (beta) lets a confidential client, an app with a back end, authenticate with a signed JWT. The **Identity provider** selected on the app's **Client authentication** tab in the Claude Console is the issuer that signs the back end's tokens. Another OpenID Connect (OIDC) provider works as a federation issuer on one condition: it must let her set the JWT's audience.

If it does, she clicks **Register a new issuer**, fills it in, and clicks **Register**. Workload Identity Federation is the other route for adding an issuer.